**I added `prStatusFooterEnabled` to my `~/.claude/settings.json` to get rid of the PR badge in Claude Code. Did I put it in the right place?**

You have the right key in the wrong file. `prStatusFooterEnabled` is one of a short group of global config keys that Claude Code keeps in `~/.claude.json` instead of a `settings.json` file. The two paths look alike: `~/.claude/settings.json` holds your user settings inside the `.claude` directory, while `~/.claude.json` is the global config file. Move the key to `~/.claude.json`.

The key does more than hide something on screen. It turns off the PR review status badge in the prompt footer and also the pull request check that runs behind that badge.